A spreadsheet add-in builds complicated formulas with Claude and then handles small wording requests. A colleague's demo on Microsoft Foundry used Claude Opus 5.6 and reduced the model's work midway through the chat. The add-in's own deployment is hosted on Azure, and the developer wonders whether the demo carries over.

The demo used per-message effort, a Messages API beta that takes a `role: "system"` message with empty `content` and a new level in `output_config.effort`, plus the `mid-conversation-output-config-2026-07-01` beta header.

Hosting matters on Microsoft Foundry. When hosted on Azure, the beta covers five models: Claude Opus 5.5, Claude Opus 5, Claude Sonnet 5.6, Claude Sonnet 5.5 and Claude Haiku 5.5. Microsoft Foundry (hosted on Anthropic) also lists Claude Opus 5.6, Claude Fable 5.2, Claude Fable 5.1, Claude Mythos 5.2 and Claude Mythos 5.1. For the Azure-hosted add-in, the developer chooses from the five, for example Claude Opus 5.5.